**My subagent sets `model` in its frontmatter, but when I dispatch it from Claude Code's agent view it runs on something else. What's overriding it?**

Dispatching a subagent that sets `model` in its frontmatter is a valid way to override the model for one background session: start the prompt with the subagent's name or mention `@name`. Two things stop its `model` from being used.

* **A `/model` choice in the dispatch input.** While one applies, the subagent's value is ignored. Enter `/model default` there to clear it.
* **Launching with `claude agents --model`.** The subagent's value isn't used in that case either. Run `claude agents` in your shell without `--model`.

Agent view is in research preview, so its interface may change.